`deny_reason` and **Custom blocked prompt message** together form what an end user reads when an AI security server denies a request or a file through Claude Enterprise Inference hooks. The server's per-request `deny_reason` comes first, when present, followed by a blank line and then the custom message. That message holds up to 500 characters, typically a contact or a place to request an exception. With none set, a built-in default directs the user to their administrators. Switching the appended text off leaves only `deny_reason`.